`daily-production-report`, the morning report skill in the Claude for Manufacturing plugin, states that "A lockout line is an instruction, not a status." On the page and in any summary or message, it tells Claude to write "lock it out". Claude is never to write "it is locked out" or "keep it locked out" unless a person or a record says that the machine is locked out. Even when such a statement exists, the lockout lines stay on the page.